**Attached the staging key to production by mistake. Fix?**

Not in place. Once a customer-managed encryption key (CMEK) is in use, a workspace or organization can't switch to a different key or return to having none. What you can do depends on the product. On Claude Platform, create a new workspace with the correct key (or with no key) and move your production traffic to it. On Claude Enterprise, where the key is added to the organization, there's no way to change keys or stop using CMEK within that organization. Don't delete the mistaken key in your key management service as cleanup, because Anthropic can't recover the data it protects once it's deleted.